**How to measure progress in a Claude Code Migration Kit project**

In Anthropic's Claude Code Migration Kit, progress on a language migration is read from files and tests. These steps follow the kit's CLAUDE.md.

1. **Confirm the planning artifacts exist.** Step 1 creates the rulebook at `migration/RULEBOOK.md`, copied from `templates/`, and the gap inventory at `migration/inventory.tsv`, produced by prompt 02. The dependency map, made by `scripts/depmap_*`, sits in `migration/depmap/` and consists of edges.tsv, order.txt and cycles.txt.

2. **Find the work manifest.** `migration/manifest.tsv` comes from prompt 01's closing action via `scripts/make_manifest.py` and is the input to Step 3, translation.

3. **Count output files.** A unit is finished when its output file is present at the path the naming rules dictate. An orchestrator's recollection that the unit was handled never makes it done.

4. **Move state out of the conversation.** If Claude catches itself keeping track of work in chat, it stops and writes a manifest instead (`scripts/queue_runner.mjs`).

5. **Keep the old code runnable.** The old code is the spec, and it must stay runnable until behavior matching, the final step, is done.

6. **Classify failing tests against the original.** A test that fails on the new code is run on the old code first. If the old code fails it too, the failure is inherited and does not belong to the migration.

7. **Leave the tests intact.** Claude may never skip, delete or weaken a test to make a queue shrink. A test that is slow but passing goes in a ledger, not a commit.